**Q: In the Common Room account-research skill, which data gets pulled for a fit question, a signals question, or a search for engineers?**

The skill, part of the Common Room plugin for Claude, maps each type of question to its own request:

- **"Is this company a good fit?"** requests `about`, `employees`, `subIndustry`, `technologies` and `leadScores`.
- **"What signals is this account showing?"** requests `leadScores`, `researchResults`, `surgingTopics`, `recentNews` and `recentJobOpenings`.
- **"Find engineers at this account"** queries Contacts with `companyWebsite` `eq` the domain and a `title` filter. For people not in the workspace, it uses `ProspectorContact` with `companyDomain` and `title`.

The fit and signals requests are properties of the account's Organization record, fetched with `commonroom_list_objects`.